A contractor building a telehealth scheduling site wants to add a small diagnostic check for Zoom calls. She has no Zoom Marketplace credentials yet and wonders whether she must get them before she can start.

She doesn't need them for this piece. The partner-built Zoom plugin for Claude, in the GitHub repository anthropics/knowledge-work-plugins, has an environment-variables reference for Zoom's Probe SDK, the toolkit that runs these diagnostics. It says: "Probe SDK does not require Zoom Marketplace credentials for core diagnostics." Under required `.env` keys, meaning settings stored in a project's environment file, it says: "None required by the SDK itself."

Her project can therefore run core Probe diagnostics without Marketplace credentials and without adding any required key to `.env`. The statement about credentials covers core diagnostics specifically.